"Is there a fee for the cheaper retry?" asks the owner of a podcast production tool. His product caches full episode transcripts on Claude Opus 5.6 and resends any refused request to another Claude model.

Fallback credit on Claude Platform, in beta under the header `fallback-credit-2026-07-01`, has no charge. It changes the rate of one group of tokens. When the retry redeems the credit token from the refusal, the tokens that the refused request read from its cache are billed at the fallback model's cache read price instead of its cache write price. The fallback model is the one serving the retry, and since cache read prices differ by model, the owner has to look up that model's rate. Everything else on the retry, such as uncached input and the output, is billed at the usual model prices. A token exists only when the refused request had the beta.